**Giving a generated page atmosphere and depth**

Layered CSS gradients, geometric patterns and contextual effects suited to the overall look are three ways to give a page's background depth. A developer whose landing page from Claude Opus 4.5 or Claude Opus 4.6 arrives on a single plain fill can ask for these techniques in the system prompt, along with an instruction not to treat solid colors as the default. Anthropic has already written that request: it is the backgrounds item in the sample prompt wrapped in `<frontend_aesthetics>` tags.